The header of the claude-for-manufacturing geometry estimate has six required fields: `contract_version`, `site`, `inquiry_ref`, `line_no`, `geometry_path` and `drawing_revision_priced_to`. The `inquiry_ref` holds the intake form's `rfq_reference`, or the inquiry's own reference where the customer gave none. The `line_no` identifies the intake form line being estimated, with one estimate per line. A further pair, `part_number` / `part_number_verbatim`, may be null on a new part that has no number yet.